When a student task depends on a visual, Anthropic's `k12-lesson-differentiation` skill (k12-teacher-skills repository) leaves two options: print the visual on the worksheet that uses it, or rewrite the task to work from what does print. The same thinking covers all named resources. They must be printed within the package, already be classroom equipment, or come with an exact title and source, linked if Claude could confirm a link. Materials that take more effort to obtain are excluded unless the teacher steered toward them. The skill calls this requirement "Classroom-ready."